`Footer` is the Claude Code keybinding context for navigating footer indicators such as tasks, teams, diff and artifacts. `footer:next` (Right) and `footer:previous` (Left) step between footer items. `footer:up` (Up or Ctrl+P) navigates up and deselects at the top, while `footer:down` (Down or Ctrl+N) navigates down. `footer:openSelected` (Enter) opens the selected item, and `footer:clearSelection` (Escape) clears the selection. The keys in parentheses are the defaults.